# Reply to a team asking to expose its internal MCP server through a Claude Enterprise MCP tunnel

Thanks for the request. An MCP tunnel is set up in three parts: an Owner creates the tunnel in claude.ai, an engineer deploys the tunnel stack, and the MCP servers are added as connectors. Here is what each group has to confirm.

**Your team.** Does the server use the Streamable HTTP transport? Does it require OAuth? Does it fit the limits for MCP servers? All three answers must be yes.

**Our claude.ai administrators.** Tunnels need the Enterprise plan, a location in a supported region, and someone with the Owner or Primary Owner role. Access isn't assumed: we ask our Anthropic account team for it. An Owner should also confirm that API key creation is turned on, since the tunnel's tokens can't be created otherwise.

**Networking.** The firewall must allow DNS, plus outbound connections on TCP 443 to the required hostnames. We have an IP allowlist, so networking needs to send an Owner the egress address to add. That is the address of the deployment or of its forward proxy.

**The cluster team.** You offered a Kubernetes cluster with 2 CPUs and 4 GiB to spare. The memory is enough, but the CPU isn't. Each tunnel pod requests 1 CPU and 1 GiB, and although two pods run, a rollout adds one, so we need room for three. Please find at least one more CPU or suggest another cluster.

Once each group has answered, I'll ask an Owner to create the tunnel and its tokens.